**Q: Claude's discovery memo already has full citations. I can paste those sections straight into my brief, right?**

Not before checking them. Claude accelerates discovery review but doesn't replace it. Before any of Claude's discovery analysis goes into a brief, a filing or a client communication, double-check three things. First, the cited document numbers should match your discovery index. Second, the dates should align with your case timeline. Third, the quotes should be accurate. Claude is excellent at identifying patterns and organizing information across hundreds of documents, and its citations make the source materials easy to locate, but confirming them remains the lawyer's job.